# Applying plugin changes to a running Claude Code session

Plugins in Claude Code can change while a session is open. Someone installs one, updates another, enables or disables a third, or edits a plugin's files on disk. Claude Code calls everything of this kind that happened since the session started a *pending change*. The session command `/reload-plugins` applies pending changes to the running session, so no restart is needed.

```text
/reload-plugins [--force]
```

Whether you have to type the command depends on where the change was made. The `/plugin` panel is the in-session interface for managing plugins, and closing it with pending changes that you made in it causes Claude Code to run `/reload-plugins` for you. Changes from outside the panel need a manual reload. A `claude plugin` command run in another terminal is the typical case.

A reload covers every active plugin and ends with a single summary line:

```text
Reloaded: N plugins · N skills · N agents · N hooks · N plugin MCP servers · N plugin LSP servers
```

A session without an interactive terminal leaves out the plugin MCP server count. If any plugin failed to load, the summary gains the text `N errors during load. Run /plugin for details.`

Two of the counts are broader than their labels suggest. The skills number includes every skill that a plugin provides, which means its `commands/` entries as well as its `SKILL.md` skills. The agents number is the total of agents loaded in the session, and that total includes agents that don't come from any plugin.